A team lead reviewing a pull request for a florist's ordering agent notices that a junior developer tried to switch off a tool by writing `org_max_permission: "blocked"`. The tool belongs to an in-process MCP server built with the TypeScript Agent SDK.

The field is part of `McpServerToolPolicy`, the entry type for an in-process server's `tools` policy list (Agent SDK v0.3.301 or later, Claude Code v2.1.301 or later). `org_max_permission` takes `'allow'`, `'ask'` or `'blocked'` and is a per-tool ceiling that an organization admin sets. It is ignored on an in-process server, so it should be left unset.

The lead suggests `permission_policy` instead, since `always_deny` blocks Claude's calls to the tool:

```typescript
tools: [{ name: "refund_order", permission_policy: "always_deny" as const }]
```

With Claude Code v2.1.324 or later, `always_deny` removes the tool from Claude's context.